**Privacy policy files for a local connector in the Claude Connectors Directory**

The privacy policy requirement for a local connector, meaning an MCP server that isn't internet-hosted, has three parts. `README.md` needs a "Privacy Policy" section, `manifest.json` needs a `privacy_policies` array when `manifest_version` is 0.2 or later, and the policies need HTTPS URLs. A missing or incomplete policy results in immediate rejection. The Claude Connectors Directory no longer accepts local servers packaged as MCP Bundles (MCPB) on their own, so a local server is distributed through the directory inside a plugin.